**Unexplained gains in hill-climbing**

An unexplained gain is an eval score increase with no identifiable behavior behind it. When hill-climbing a Claude-powered app (changing it in rounds against a fixed eval), such a gain is as likely noise or a measurement artifact as a real improvement. Every delta should be tied to a mechanism. Suitable evidence includes a shift in how often the mechanism engaged or specific flips in the traces. Deltas lacking such evidence deserve distrust.